The platform group at an online education company is building an internal dashboard. Course authors should be able to add a container setup for their grading agents, browse the existing setups, and open one to see its details. So far the group has tracked all this in a spreadsheet.

Claude Managed Agents (beta) calls these setups environments, reusable configuration templates for the containers that sessions run in, and exposes an endpoint for each dashboard action:

```
POST /v1/environments
GET  /v1/environments
GET  /v1/environments/{id}
```

The `POST` creates an environment. `GET /v1/environments` lists them, and `GET /v1/environments/{id}` retrieves a single one for the detail view. The list is paginated with `limit` and `page`, so the browse screen should request environments page by page and not assume that one response holds them all.